Deciding that a ticket tracker should be reachable by Claude, that only Engineering should get it, and that Claude may write to it involves three distinct choices in Claude Enterprise. They correspond to the connector controls held by an Owner or Primary Owner: adding the connector to the organization, per-group scoping, and access depth. The last of these, read-only versus read-write, can be chosen only where the particular connector offers it.